**Reviewing a colleague's migration PR, I noticed an `anthropic-workspace-id` header on every Messages call. We never sent that on Bedrock. Can it be removed?**

Leave it in. Claude Platform on AWS requires `anthropic-workspace-id` on inference requests, and on resource requests as well, so check that the PR covers those calls too.

You haven't met the header before because it doesn't apply to either Amazon Bedrock integration, neither `bedrock-mantle` nor `bedrock-runtime`. It is an addition for anyone migrating, whichever side of Bedrock they come from. Even a `bedrock-mantle` integration, whose request bodies are already in Messages API format, has to add this header along with its new base URL, SigV4 service name and model IDs.